A real-estate analyst named Lucía has an agent with a dozen custom tools. One of them returns old listings full of dead links, and she wants the agent to skip URLs from that tool while still following URLs from the rest.

In the Anthropic Terraform provider, her `anthropic_beta_agent` resource can do this with `web_fetch.url_sources.client_tool_results.except.tools`. That list names the tools whose results do not contribute URLs for the web_fetch tool to fetch. It takes between 1 and 128 entries, each with a different name.

```terraform
client_tool_results = {
  except = { tools = [{ name = "archived_listings" }] }
}
```

If the old listings are cleaned up later, Lucía cannot simply delete the entry and leave the brackets, because an empty list is rejected. To leave out no tool's results she uses "all" instead, written `client_tool_results = { all = {} }`.